The Human Resources plugin is an optional step when building an offer package (candidate email, filled offer fields, and HTML deck) in Claude Cowork. If your admin manages plugins and this one isn't available yet, you can skip installing it. A plain prompt asking Claude to put together the offer package works without the plugin.